**Q: I'm new to the Zoom Meeting SDK on Windows. How can I tell how good my outgoing video is compared with the video coming in?**

Call `GetVideoConnQuality` on the meeting service once for each direction. The Zoom plugin for Claude, in Anthropic's `knowledge-work-plugins` repository, shows this in its service quality example: `true` gives the quality of the video the local user is sending, and `false` gives the quality of the video being received. Each call returns a `ConnectionQuality` enum value such as `Conn_Quality_Good`.

```cpp
ConnectionQuality sentQuality = meetingService->GetVideoConnQuality(true);
std::cout << "Sent video quality: " << sentQuality << std::endl;

ConnectionQuality receivedQuality = meetingService->GetVideoConnQuality(false);
std::cout << "Received video quality: " << receivedQuality << std::endl;
```

One requirement applies: at least 2 users must be sending/receiving video.